The Chariot plugin for Claude, which lets nonprofits manage donations and export their data for reporting, lists tools for exports, uploads and filter views. The export tools are `create_export`, `get_export` and `get_export_download_url`. Uploads are represented by `create_asset_upload_url` and `finalize_upload`, and filter views by `create_filter_view` and `delete_filter_view`.